An engineer building a meeting summarizer keeps cutting long transcripts into pieces so a model can read them, and errors keep creeping in. That splitting is called chunking, and Nevis, an AI platform for wealth management, ran into it while evaluating models. The other models Nevis tested required chunking of meeting transcripts, a step it found error-prone. Claude, in the Opus 4.5 and Haiku 4.5 versions Nevis selected, could process an entire meeting transcript in a single request, which removed the chunking step. Meeting transcripts are central to the Nevis product: its AI Meeting Agents create transcripts, correct speech-to-text errors and generate client meeting summaries and notes. Anthropic's case study lists single-request transcript processing among the reasons Nevis chose Claude.